**Getting a Claude doc into Word, PDF, Google Docs or slides**

When a document written in Claude Docs has to become a presentation, ask Claude to convert it with Claude Slides. When it has to become a .docx file for Word, a .pdf, a Markdown .md file, or a document in Google Docs, choose that format from the doc's export options. HTML and plain text are available too, found under "More formats." All six formats are reached by clicking "Export."